A plant manager signs in on his own account, but the decision to blame a vendor for a defect belongs to his quality director. He wonders whose name will be recorded, and whether the conversation will fill up with machine-readable data as work passes from one step to the next.

The `supplier-escape-to-alternate-source` skill in the Claude for Manufacturing plugin sets three rules on this, all following the plugin's `shared/replies.md`. The name on an approval is asked for and never taken from the account, so Claude is told to ask who approved. A record handed to another skill is saved and summarised, never pasted as raw YAML. Memory blocks are written where the plant's memory lives. The skill chains `ncr-writeup`, `root-cause-capa` and `supplier-quote-request`, so records do pass between skills during a run.